**Q: I've written a detailed financial prompt for Claude. Should I run it on my full company list straight away?**

Try it small first. When you run financial analysis with Claude, start with smaller test requests and scale up afterward. For instance, run the prompt on a few companies over a short date range, look at what comes back, and then extend it to more companies or periods. Large data requests can slow the analysis down and produce output that is hard to interpret, so a small trial is the more efficient place to begin. When you do scale up to a large set, work in groups of 5-10 companies and combine the results.